**What call changes the costing method in TRES Finance, and can one year use a different method from the default?**

The tres-cost-basis skill in the TRES Finance plugin for Claude Code uses the GraphQL mutation `updateCostBasisStrategyByDate(defaultStrategy: CostBasisStrategy!, strategyPeriods: [CBStrategyPeriodInput]!)`, which returns `success` and `message`. A different method for a date range goes in `strategyPeriods`, where each period has a `startDate`, an `endDate` and a `strategy`. These variables keep FIFO as the default and apply LIFO to 2024:

```json
{
  "defaultStrategy": "FIFO",
  "strategyPeriods": [
    {
      "startDate": "2024-01-01T00:00:00Z",
      "endDate": "2024-12-31T23:59:59Z",
      "strategy": "LIFO"
    }
  ]
}
```

The mutation replaces all existing periods, and the skill has Claude confirm with the user before running it.